Removed is one of the three feature states in SEP-2596 (created 2026-04-17), the lifecycle policy for Model Context Protocol (MCP) specification features. A Removed feature has been deleted from `draft` and will be absent from the next Current revision. Its documentation does not disappear: it stays in the Final revision where the feature last appeared, a Final revision being one that a later revision has superseded. Implementations that target the next Current revision MUST NOT depend on the feature.